People without an account yet are turned away from a Claude for Government tenant for as long as no routing rule points at an active organization. The fix belongs to the tenant administrator: create an organization on the **Organizations** page if the tenant lacks an active one, then set up a rule under **Routing rules**. The tenant admin portal's Readiness page reports this gap as the check **Add a routing rule**.